**I'm parsing Claude Code Review repository updates and defaulting a missing approvals flag to false. Safe?**

That default will mislabel some events. In the `claude_code_review_repository_updated` activity from the Compliance API feed (`GET /v1/compliance/activities`), `approvals_enabled` says whether Claude Approvals is on after the change, and it can be absent for two different reasons. One is that no value is saved, which isn't an off: a repository then follows its GitHub organization's value. The other is that Claude Approvals was off both before and after the change. The companion field `previous_approvals_enabled`, which holds the value before the change, behaves the same way. It is absent when no value was saved, or when Claude Approvals was off before and after. Absence alone therefore doesn't tell you which case applies.